# Worked example: one Claude Code session in screen reader mode

A developer running Claude Code 2.1.181 or later wants to try screen reader mode for a single session, so she launches the CLI with its flag:

```bash
claude --ax-screen-reader
```

She asks Claude to fix a failing test. Her request is labeled `you:`, and the answer begins with `claude:`. As Claude works, lines describing tool activity start with `tool:`. No spinner or progress animation redraws itself in place. That information comes through as plain text that reads in order, and decorative characters such as box-drawing lines have been removed.

Partway through, the terminal's alert sound plays. A permission prompt has appeared, and it opens with `Permission Required:`. How she responds depends on the kind of prompt. When Claude Code presents a menu in this mode, she hears each option as a numbered line, types the number she wants and presses Enter, with no highlight to move using the arrow keys. When the question is yes or no, she types `y` or `n` and presses Enter.

The bell rings on two other occasions: when a long-running tool finishes and when Claude completes its reply. Had she heard nothing, the place to look would be the bell setting of her terminal application, as some terminals keep the alert sound off by default.

Afterward she uses the terminal's search to find `tool:` and jumps among the tool activity to review what happened.